Four areas call for immediate attention from any organization setting its priorities for 2026: getting multiple agents to work in coordination, scaling up human oversight of agents, bringing agentic coding to people outside engineering, and building security architecture into the design of agentic systems. This four-item agenda is Anthropic's recommendation, and it appears under "Priorities for the year ahead" in the 2026 Agentic Coding Trends Report.